# How to send a one-turn instruction with caching in the Python SDK

This recipe uses the Claude Messages API and Claude Opus 5.6 to add a system instruction that lasts one turn while the earlier prompt stays cached.

```python
import anthropic

client = anthropic.Anthropic()
migration_notes = "..."  # long text that stays the same across requests

response = client.beta.messages.create(
    model="claude-opus-5-6",
    max_tokens=4096,
    messages=[
        {
            "role": "user",
            "content": [
                {"type": "text", "text": migration_notes},
                {
                    "type": "text",
                    "text": "Draft a short status update from these notes.",
                    "cache_control": {"type": "ephemeral"},
                },
            ],
        },
        {
            "role": "system",
            "clear_at": "next_user_message",
            "content": "The reader is on call: keep this reply under 50 words.",
        },
    ],
    betas=["mid-conversation-system-clear-at-2026-08-21"],
)
```

1. **Turn caching on.** A system message inside `messages` makes no cache entry of its own. The request needs `cache_control`, as an explicit breakpoint on a content block like the one above or as the top-level automatic caching field.
2. **Mark the stable prefix.** Choose the last block that will not change between requests. Here it is in the message history, though the end of your tool definitions or of the top-level `system` field also qualifies.
3. **Append the system message after the breakpoint.** The prefix hash is unaffected, so the cache keeps hitting.
4. **Set `clear_at`.** The value `"next_user_message"` makes the message turn-scoped, so the model stops receiving it once a later user message exists. The only other value is `"never"`; anything else returns `Input should be 'next_user_message' or 'never'`. On a non-system message the error is `clear_at is only permitted on role 'system' messages`.
5. **Enable the beta.** Without `mid-conversation-system-clear-at-2026-08-21` in the `anthropic-beta` header, you get an error of the form `messages.3.clear_at: Extra inputs are not permitted`. For InvokeModel on Amazon Bedrock (`bedrock-runtime`), list the value in the request body's `anthropic_beta` array.